# Choosing an update strategy for Claude Desktop in a 3P deployment

A third-party (3P) deployment of Claude Desktop has three ways to handle new versions.

| Need | Choice |
|---|---|
| Fixes should reach users without work from IT | Leave auto-update enabled (recommended) |
| Devices should receive releases later | Switch to a slower release channel |
| IT wants to set the schedule for every version | Disable auto-update and distribute new versions through the MDM |

## When the slower channel fits

The `releaseChannel` key selects the channel. Its default, `stable`, gives devices each release as it rolls out. Setting it to `staggered` puts devices typically 7-14 days behind `stable`. Usually once a week, Anthropic takes a tested release from `stable` and marks it as the new `staggered` release, though urgent fixes may be released sooner. The cost of the delay is that features and fixes, security fixes included, arrive later on `staggered` devices.

Rule the option out for Linux devices and for installs from the Microsoft Store, because `releaseChannel` has no effect on either.

## A change that cannot be walked back

Switching a device from `staggered` to `stable` updates it to a newer release, and putting `staggered` back does not return it to the older one. Since `stable` is the default, the same thing happens when `releaseChannel` is removed or is set only in a place the device doesn't read. A device on `staggered` whose version is ahead of the current `staggered` release receives no updates at all until `staggered` passes that version.